Whether users keep the hooks in their own settings files is the question that separates two Claude Code controls over mods (plugins whose code runs inside Claude Code). If those hooks should be blocked, and nothing but built-in mods and the organization's mods should load, the setting is the broader `allowManagedHooksOnly`. If the aim is just to refuse the mods users bring, leaving their settings hooks, status lines, and `/goal` functional, the narrower choice is the built-in guard's option `allowManagedModsOnly`, set in managed settings.